Before approving a change ticket, Tomás, a cluster administrator at a university, wants an inventory of what a colleague's sandbox installation will add to a shared Kubernetes cluster. The ticket says only "install the sandbox chart".

The chart in question is cma-sandboxes, the Helm chart for the Kubernetes recipe in the anthropics/anthropic-cli repository. A release, meaning one installation of the chart, puts three groups of objects into a single namespace:

- For the dispatcher: the `cma-dispatcher` Deployment, Service and RBAC (its role-based access rules).
- For the sandboxes: the `cma-sandbox` ServiceAccount, SandboxTemplate and SandboxWarmPool.
- For traffic control: the NetworkPolicies.

Tomás should not expect the Agent Sandbox controller, the namespace, the Secrets or the CA ConfigMap on that list, because the chart leaves those to the operator. Running `helm template` against the chart renders the objects for his review without installing them.